**Q: My Claude profile is getting cluttered. Is there something like folders for artifacts?**

Yes, the feature is called collections, which group the artifacts on a Claude profile (in beta on Ultra plans). To use one:

1. Open the three-dot menu on an artifact on your profile.
2. Select "Add to collection."
3. Pick an existing collection or choose "New collection."

You can have up to 20 collections, with up to 100 artifacts across all of them. An empty collection shows only to you. Adding or changing collections requires a paid plan, and Anthropic checks collection names against its profile rules.